Before recommending a tool to her colleagues, a platform engineer named Ingrid liked to know how widely it had been adopted. She was considering one that keeps Claude's project notes in good shape and wanted a number to put in her recommendation.

The Claude marketplace listing for the CLAUDE.md Management plugin showed 287,247 installs. That figure is the count displayed on the listing at claude.com/marketplace/plugins/claude-md-management at one point in time, so Ingrid should quote it as what the listing showed. Beside the number, she can describe what the plugin offers: tools to maintain and improve CLAUDE.md files, which hold project memory for Claude. Those tools are the `claude-md-improver` skill, which audits file quality, and the `/revise-claude-md` command, which captures session learnings.